A tool hosted on a remote Model Context Protocol (MCP) server may put an image, such as a chart, in its result. Getting that image itself in front of Claude is the purpose of a change that Anthropic's Claude changelog announced on December 18, 2026. With the change, which was released in beta on the Messages API, the image in the tool's result is handed on to Claude. The component that hands it on is the MCP connector.